**Q: With the Regulatory Legal plugin, do I have to wait for the Monday digest to find out what's new? I assumed that was the only output.**

No. The Regulatory Legal plugin for Claude Cowork includes a skill for an on-demand check:

```
/reg-feed-watcher
```

It checks the regulatory feeds now and reports what is new since the last check. The results are filtered by your materiality threshold, your own bar for what is significant enough to report. The plugin learns that threshold through a separate skill, `/cold-start-interview`, which also builds your watchlist. Once `/reg-feed-watcher` turns up a change you care about, `/policy-diff` can diff that change against your indexed policy library.